**Q: I'd love to know what a finished sheet looks like color-wise if I give Claude no template. Does the comps-analysis skill go colorful or keep it plain?**

It stays plain. In Anthropic's anthropics/financial-services repository, the comps-analysis skill limits its default palette for comparable company analyses to dark blue, light blue, light grey and white. It says a clean sheet uses 3-4 colors total and rules out greens, oranges, reds and multiple accent colors, unless the user's template says otherwise.

- **Section headers:** dark blue background (`#1F4E79` or navy `#17365D`), white bold text, shaded across the full row.
- **Column headers:** light blue background (`#D9E1F2` or a similar pale blue), centered black bold text.
- **Data rows:** white background.
- **Statistics rows:** light grey background (`#F2F2F2`), black text, left-aligned labels.